**Finance asked why a Claude Managed Agents session ended up above the budget we set on it. I told them that's impossible. Was I wrong? It used async tools.**

Yes, it can happen. On a session with async tools (beta), the server checks the session budget at two points: ahead of each model request, and when one of the agent's scripts makes a call. Work that is already open can carry on when the cap is reached, so the session's list cost can pass the budget.

The budget still limits cost, but it isn't a guaranteed maximum. Remember also that it has to be set in the request that creates the session, since one can't be added afterward.